Ask the agent to run one of the MCP server's tools: seeing the tool call and then its result shows that a Claude Managed Agents session reaches a server behind an MCP tunnel (Claude Platform research preview). Just before that test, as you finish the session setup in the Claude Console, attach only the vaults the session needs, and tick the box stating that you are authorized to use any vault you keep. That cleanup is done under **Credential vaults**.